At a podcast studio, interviews happen over Zoom and a server captures the live audio. Dele, the studio's engineer, only needs the interview portion. Once the host says goodbye, he wants his server to stop receiving media in an orderly way, even though the meeting carries on.

Zoom Realtime Media Streams (RTMS), the WebSocket-based service that delivers live Zoom media to a backend, has a message pair for this. The zoom-rtms skill in the partner-built Zoom plugin (GitHub repository anthropics/knowledge-work-plugins) says the March 2026 protocol changes added a graceful client-initiated shutdown, and notes that graceful close is explicit now.

RTMS uses a signaling socket and a media socket. To terminate the stream cleanly, Dele's backend sends `STREAM_CLOSE_REQ` over the signaling socket and then waits for `STREAM_CLOSE_RESP`.